**The routine registry canvas in the On-Call Kit**

The routine registry canvas in the On-Call Kit (anthropics/oncall-kit) is the at-a-glance view of which routines, meaning Claude's standing work, are set up in a channel. It gives the same answer as asking "what routines are set up here?" Claude curates it under the title "Standing work in this channel", as a canvas or a pinned note. The weekly handoff includes a drift check, which verifies that the registry still matches what is actually installed.